Unexpected network calls, odd patterns of file access and actions unrelated to the advertised purpose are warning signs in a package of instructions and code meant for Claude. Finding them takes a review of every bundled file, including scripts, images and other resources as well as the main `SKILL.md` file. The right mindset is the one used for installing software, with extra care where a production system touches critical operations or sensitive data. That audit is the step to take before using Agent Skills whose origin is unknown or untrusted.